Token rotation for a Helm-deployed MCP tunnel on Claude Platform (research preview, programmatic access) is tied to an upgrade. You raise a counter in `values.yaml`, and the following upgrade rotates the tunnel token. A deployment that started at `"1"` would move to this:

```yaml
tunnel:
  tokenVersion: "2"
```

The counter's full path in the chart's values is `tunnel.tokenVersion`.